Checking a call's permission outcome before executing it is a step that your own code must take for one kind of tool in the Claude Managed Agents beta. That kind is the custom tool. A permission policy still applies to these calls, but your application is what carries them out, so it looks at the outcome of every call first and only then runs it.